**The pre-restore agent list and how it decides what to pause**

The list of agents noted as `pausing` or `paused` before a self-hosted Claude Managed Agents restore drives the administrator's next move: pause each agent on it again. Without such a list, read the agents now and note the paused ones, but pause all agents, archived ones too, because pauses newer than the backup are missing. An agent you didn't note may be unpaused later only if you're sure it wasn't paused before the restore. Either way, repeat each forced stop and redo other later changes, such as revoking keys.